**Q: I thought you had to install a Claude Code plugin before you could get a full list of its components. Is there really no other way?**

Installing isn't required. Clone the repository containing the plugin's directory, then point Claude Code at it from your shell:

```bash
claude --plugin-dir <plugin directory> plugin details <plugin name>
```

This reads the plugin's files and doesn't start a session. The output is a `Component inventory` of what Claude Code finds there: skills and commands, agents, hooks along with the event each one is tied to, and MCP and LSP servers. Pair it with reading `hooks/hooks.json`, `.mcp.json`, and the files in `bin/` to learn which commands and executables sit behind those components.